Mei maintains the identity service behind a logistics company's remote MCP server. Her OAuth code follows the standard closely: it ignores the port when a return address uses `127.0.0.1`, but demands an exact match for `localhost`. Developers connecting from Claude Code still fail to finish signing in.

Claude Code declares two redirect URIs in its Client ID Metadata Document, the published description of it as an OAuth client at `https://claude.ai/oauth/claude-code-client-metadata`:

```text
http://localhost/callback
http://127.0.0.1/callback
```

An authorization server should match both with the port component ignored, because Claude Code's port varies per session. RFC 8252 section 7.3 requires this port-agnostic match for the IP-literal form, `127.0.0.1`, which Mei already handles. She needs to apply the same match to `localhost` so that Claude Code works, even though RFC 8252 section 8.3 discourages `localhost`.